A backend developer at a property management firm runs a job in which Claude turns each building's figures into a workbook and a slide deck. He starts a fresh conversation for every file and suspects the setup could be leaner.

The Claude Skills Cookbook offers four performance tips for Skills, Claude's loadable packages of instructions and code. First, use progressive disclosure: Skills load in stages, which minimizes token usage. Second, batch operations by processing several files in one conversation, which speaks directly to his one-conversation-per-file pattern. Third, compose skills, combining more than one for a complex workflow, such as the built-in Excel skill `xlsx` and PowerPoint skill `pptx` for his workbook and deck. Fourth, which the cookbook calls cache reuse, use container IDs to reuse skills that are already loaded.